**Precedence of srt network request rules**

The network request rules of the Anthropic Sandbox Runtime (srt) resolve in a fixed order: a deny beats an ask, and an ask beats an allow. This differs from srt's filesystem rules, where `allowRead` re-allows paths inside a denied region. For network requests, `allowRead` does not reopen `denyRead`, and exceptions are written in `unless` instead, as in this `denyWrite` entry:

```json
{
  "path": "git.example.com/**/git-receive-pack",
  "unless": ["git.example.com/my-org"],
  "reason": "Push to my-org only"
}
```